**Where does my GitHub token go when a Claude Managed Agents session needs a repo? I was about to embed it in the URL.**

It has its own field. A `github_repository` resource, passed in the `resources` list of `client.beta.sessions.create`, carries the token in `authorization_token`, which this Python example reads from an environment variable:

```python
import os

resources = [
    {
        "type": "github_repository",
        "url": "https://github.com/owner/repo",
        "mount_path": "/workspace/repo",
        "authorization_token": os.environ["GITHUB_TOKEN"],
        "checkout": {"type": "branch", "name": "main"},
    }
]
```

The other fields each answer one question. `url` identifies the repository, `mount_path` says where it is mounted (`/workspace/repo` here), and `checkout` selects the branch, in this case `main`.